A successful `terraform apply` with the beta `anthropics/anthropic` provider starts no Managed Agents session, since creating sessions falls outside what Terraform does. That job belongs to the application, or to a deployment acting on its schedule. To hand over the IDs a session needs, expose each resource's `id` attribute through an `output` block, shown here for resources named `reviewer` and `ci`.

```hcl
output "agent_id" {
  value = anthropic_beta_agent.reviewer.id
}

output "environment_id" {
  value = anthropic_beta_environment.ci.id
}
```